**Am I right that I still have to check attendance, quorum and the vote counts myself after Claude drafts minutes with the corporate-legal plugin?**

Yes. The board-minutes skill in Anthropic's corporate-legal plugin (anthropics/claude-for-legal on GitHub) has Claude append a review checklist to verify before circulating, and its first four items cover exactly this ground:

```
□ All directors confirmed present/absent (check against actual attendance)
□ Quorum confirmed correct
□ Resolution language matches what was actually approved (check wording carefully)
□ Votes recorded correctly — any abstentions or dissents to note?
```

The reviewer compares each director's listed presence or absence with who really attended, confirms the quorum, reads the resolution wording against what the board approved, and makes sure the votes are right, including any abstentions or dissents.